**Preflight checklist for a session with async tools (Claude Managed Agents, Python SDK)**

Claude Managed Agents is in beta under the header `managed-agents-2026-04-01`. Its async tools setting lets an agent go on working and answering messages while its tool calls are in progress. Two of the choices below are fixed once the session exists, so go through the list before calling `create`.

1. **Main agent.** Confirm that the agent is configured and that its model supports async tools.
2. **Listed agents.** Check every predefined agent that the main agent lists for subagents or workflows. Each one needs a supported model too.
3. **Environment.** Have an agent environment ready, because the request takes its ID.
4. **Tooling.** Update the SDK or the CLI to the latest version.
5. **Scope.** Accept that the setting applies to the primary thread, to subagents and to the threads of workflow runs.
6. **Spending.** Async tools can add runtime and token costs. If you want a cap, put a session budget in the creation request itself, since none can be added later. The budget's amount is in cents, so "500" means $5.
7. **Permanence.** The value of `async_tools` can't be changed on an existing session.

With the list cleared, create the session:

```python
session = client.beta.sessions.create(
    agent=agent.id,
    environment_id=environment.id,
    async_tools={"type": "enabled"},
)
print(session.id, session.async_tools.type)  # sesn_01... enabled
```

The printed `enabled` confirms that the setting took effect. This request includes no budget, so it skips item 6. The field is spelled `asyncTools` in the Java and PHP SDKs and `AsyncTools` in C# and Go.